Claude Managed Agents (beta) works with fourteen model IDs from the 5-series and preview group:

- Fable: `claude-fable-5-2`, `claude-fable-5-1`, `claude-fable-5`
- Mythos: `claude-mythos-5-2`, `claude-mythos-5-1`, `claude-mythos-5`, `claude-mythos-preview`
- Opus: `claude-opus-5-6`, `claude-opus-5-5`, `claude-opus-5`
- Sonnet: `claude-sonnet-5-6`, `claude-sonnet-5-5`, `claude-sonnet-5`
- Haiku: `claude-haiku-5-5`

The chosen model is set on the agent definition. Several 4-series models are supported as well.